Energy Aspects, the company behind the plugin of the same name in the Claude marketplace, is described in its listing as an independent research firm. The listing states that the firm is "trusted by traders, investors, and energy professionals worldwide." Its plugin gives AI agents access to the firm's energy market research and data.